Two optional string headers and one optional array header can accompany a request that fetches a memory store, the container for agent memories in Claude Managed Agents. The strings are `anthropic-version` and `anthropic-workspace-id`, and the array, whose items are of type AnthropicBeta, is `anthropic-beta`. These are the headers listed for the Claude API's beta Retrieve a Memory Store endpoint at `GET /v1/memory_stores/{memory_store_id}`.